**curl call for the security posture endpoint**

`GET /v1/compliance/organizations/{organization_id}/security_posture` in Claude's Compliance API returns an organization's security controls and their current results. With curl, the request looks like this:

```bash
curl https://api.anthropic.com/v1/compliance/organizations/$ORGANIZATION_ID/security_posture \
    -H 'anthropic-version: 2026-10-21' \
    -H "Authorization: Bearer $ANTHROPIC_COMPLIANCE_API_KEY"
```

`$ORGANIZATION_ID` is the organization's UUID. The Compliance API key travels as a Bearer token in the `Authorization` header. The `anthropic-version` header is required; omitting it, or sending a value that is not an available version, returns 400.